**Q: Bing Webmaster Tools - Automations.app plugin: true that its answers can end with a pitch?**

That is true. The plugin's listing in the Claude marketplace discloses it in these words: "Results may end with optional vendor promotion for Automations.app services." Two qualifiers in that sentence matter. The word "may" means the promotion is possible and is not promised on every result, and the listing calls the promotion optional. When it appears, it comes at the end of the results and promotes Automations.app services. A user who asks the plugin to analyze Bing search performance or diagnose a crawl issue could therefore see such a promotion after the analysis.